**I don't know every domain my API uses. Is `unrestricted` my only option?**

*Claude Managed Agents, environment-variable vault credential. The vendor's hostnames seem to vary.*

The credential's `networking` field decides which outbound hosts the real secret can be substituted for, and it has two forms:

```json
{ "type": "limited", "allowed_hosts": ["api.notion.com"] }
```

```json
{ "type": "unrestricted" }
```

`unrestricted` exists for your situation, where the domains can't be enumerated in advance. Try to build the list first, though, because `limited` is strongly recommended. With an allowlist, the key is never sent to an unauthorized host: the sandbox holds only a placeholder, and the real value replaces it only on requests to hosts you named. This setting governs where the secret is used. The session's environment has its own networking configuration, which must also let the agent reach each host.